ngrok's request log is the tool for diagnosing the Linear × Claude Managed Agents bridge when "Thinking…" appears in Linear but no reply follows. Read it with:

```bash
curl localhost:4040/api/requests/http
```

No POST to `/managed-agents/webhook` means a workspace mismatch on the Anthropic side or an endpoint that was not saved. A POST that arrives and gets a 401 means a signing key mismatch. If the log shows `could not post to linear=…`, the message names the cause, usually a missing `.linear-tokens.json` entry, which is fixed by reinstalling at `/oauth/authorize`.